Newly hired as a bookkeeper, Lena wants two reference files: a list of the organization's wallets and the list of accounting categories that entries are booked to. The `tres-report-create` skill in the TRES Finance plugin for Claude Code places these in two catalog categories, called `entitiesType` values, and identifies each report by an `exportFormat`.

The ACCOUNTS reports are Organization Wallets (INTERNAL_ACCOUNTS), Contacts (CONTACTS) and Third Party Addresses (THIRD_PARTY_ADDRESSES). The GENERAL reports are Chart of Account (CHART_OF_ACCOUNT), ERP Rules (ERP_RULES) and Connected Custodians (CONNECTED_CUSTODIANS).

Lena's first file is Organization Wallets, exported with INTERNAL_ACCOUNTS, and her second is Chart of Account, exported with CHART_OF_ACCOUNT. Although they fall under different categories, both ACCOUNTS and GENERAL reports are triggered through the same GraphQL query, `internalAccount`.